A usage chart for a board-game rules assistant groups Claude API calls by workspace. Its author added a special case: if the response names no workspace, file the call under "default." The "default" bar has stayed at zero since launch, while an unfamiliar ID collects most of the traffic.

The special case rests on a wrong assumption. The Claude API's `anthropic-workspace-id` response header reports the workspace that the request's credential resolved to, and it is present even when that workspace is the organization's default one. The default workspace shows up with an ID like any other, in the form `wrkspc_01AbCdEfGhJkLmNpQrStUvWx`.

The unfamiliar ID may simply be the default workspace. The fix is to delete the missing-header branch, group by the header's value, and map the default workspace's ID to a friendly label on the chart.